**I've filled in the what-happened, impact, status and ETA lines of the /draft-response outage template. My understanding is that it also has the sender personally commit to tracking the incident. Correct?**

Yes. In Anthropic's customer-support plugin, the `/draft-response` outage template continues past those four labeled fields with the line "I'm personally tracking this and will update you as soon as we have a resolution." Just before it, the message offers a workaround the customer can use in the meantime, if one applies. It also points to the status page URL for real-time updates. The close apologizes for the disruption to the customer's team, says the issue is taken seriously, and states what is being done to prevent recurrence when that is known.